**`s3:ListBucketVersions` with `s3:GetObjectVersion`**

`s3:ListBucketVersions` and `s3:GetObjectVersion` extend a user's access to the earlier versions of Transcript and Safety Case files in a customer-owned S3 bucket for Enterprise Frontier Safeguards (EFS, in beta). They add to the read permissions `s3:GetObject`, `s3:ListBucket`, and `kms:Decrypt` instead of replacing them. Keep both within the same limits: `transcripts/`, `review-cases/`, `review-responses/`, `review-summaries/`, and `review-notices/`.